**Prompt caching as a cost lever on Claude Platform**

Prompt caching is the Claude Platform feature that caches context repeated across requests. Anthropic sorts cost levers into two groups: free wins, which cut spend without touching quality, and tradeoffs, which exchange cost for intelligence. Prompt caching is the largest of the free wins. Since it lowers the bill with no loss in quality, Anthropic recommends turning it on for any workload and any Claude model. The other free wins are token hygiene, a prompt audit against the model in use, and batch processing.